Citations, Files, and web search and fetch are three Claude Platform capabilities that concern the information Claude works from. Citations ground Claude's responses in source documents. Files lets developers upload documents and reference them across conversations. Web search and fetch bring current data from the web into Claude.